A stray space at the end of a sandbox path began to count as part of the name in Claude Code on December 16, 2026. On macOS, Linux and WSL, such an entry granted access only to the name spelled exactly that way, so accidental trailing spaces needed deleting. Version 2.1.349 made the change, which covered the paths in `allowRead` and `allowWrite`.